A trademark attorney installs the IP Counsel Plugin (`ip-legal`) from Anthropic's claude-for-legal repository, runs a first memo, and finds every case marked for checking, with a note at the top about unverified sources. She wonders whether something is broken.

Nothing is. The plugin's README advises connecting a research tool first, because the citation guardrails depend on it. Without one, every citation is tagged `[verify]`, and the reviewer note above each deliverable records that sources weren't verified. The plugin works either way, but it does more of the verification when a research tool is connected.

She can carry on and check each citation herself, or connect one of the legal research connectors, CourtListener or Descrybe, so that citations retrieved through them arrive tagged with their source.